The value awaited from `runner.generateToolResponse()` in the Claude TypeScript SDK's beta tool runner is a message holding the turn's tool results. Error-checking code guards it twice before looping: the message must exist, and its `content` must not be a string. A block then counts as a failure when it is a `tool_result` with `is_error` set.

```typescript
if (toolResultMessage && typeof toolResultMessage.content !== "string") {
  for (const block of toolResultMessage.content) {
    if (block.type === "tool_result" && block.is_error) {
      throw new Error(`Tool failed: ${JSON.stringify(block.content)}`);
    }
  }
}
```